**Maximalist and minimalist directions compared in the frontend-design skill**

Among the example Skills (custom instruction files for Claude) in Anthropic's November 19, 2025 article on creating Skills is frontend-design, which treats loud and quiet interfaces as equally valid. It tells Claude to pick an extreme tone. "Maximalist chaos" and "brutally minimal" both appear in its list of inspirations, alongside retro-futuristic, organic/natural, luxury/refined, playful/toy-like, editorial/magazine, brutalist/raw, art deco/geometric, soft/pastel and industrial/utilitarian. In the skill's words, "the key is intentionality, not intensity."

**Where the two differ.** The skill tells Claude to match implementation complexity to the vision.

| Direction | What the skill says it needs |
|---|---|
| Maximalist | Elaborate code with extensive animations and effects |
| Minimalist or refined | Restraint, precision, and careful attention to spacing, typography and subtle details |

The guidance on layout also leaves a choice open, since it accepts either generous negative space or controlled density.

**What the skill states without regard to direction.** Layouts should be unexpected, drawing on asymmetry, overlap, diagonal flow and elements that break the grid. Backgrounds should create atmosphere and depth and not default to solid colors. The techniques named for this are gradient meshes, noise textures, geometric patterns, layered transparencies, dramatic shadows, decorative borders, custom cursors and grain overlays, applied so that they match the overall aesthetic.

Motion is handled the same way. For plain HTML, Claude is to prioritize CSS-only solutions, and for React it is to use the Motion library when available. The skill favors high-impact moments: it holds that a single well-orchestrated page load, with reveals staggered through `animation-delay`, delights more than micro-interactions scattered around the page. It also asks for surprising scroll-triggered and hover states.